No unsuffixed scope appears for any Zoom Account "Accounts" endpoint: the scopes there start with `account:` and finish with `:master` or `:admin`, and a `:master` scope is present on every endpoint. Whiteboard Export, File, Import, Project and Settings endpoints follow another pattern, offering a plain scope such as `whiteboard:read:file` together with an `:admin` one such as `whiteboard:read:file:admin`. Both patterns can be seen in the Zoom plugin's granular OAuth scopes reference in Anthropic's knowledge-work-plugins repository.